`/domino-trace-setup` is a command in the Domino Data Lab plugin for Claude that sets up GenAI tracing for an agent or an LLM (large language model) application. The marketplace listing says it adds three things: Domino SDK imports, `@add_tracing` decorators, and `DominoRun` context.

```
/domino-trace-setup
```